`max_tokens`, a timeout, a turn cap and a task budget are levers for shortening the worst-case latency of a Claude API agent, meaning its slowest tasks. A timeout and a turn cap bound the agent loop as a whole, while `max_tokens` caps each individual call. In addition to these caps, you can give the model a task budget or tell it the elapsed time.